**Keeping an Anthropic API key out of the repository**

A key typed straight into a workflow file, as in `anthropic_api_key: "sk-ant-..."`, is exposed. To avoid this, store the key as a GitHub Actions secret and let the workflow refer to it by name:

```yaml
anthropic_api_key: ${{ secrets.ANTHROPIC_API_KEY }}
```

This rule comes from the Security Best Practices part of the Claude Code Action setup guide (`docs/setup.md` in anthropics/claude-code-action), which says: "Never commit API keys directly to your repository! Always use GitHub Actions secrets."